**Why does the Microsoft 365 connector want three redirect URIs? Can I skip the broker ones?**

Register all three for Claude for Government's connector, even if you're unsure you need them:

```text
http://localhost
ms-appx-web://Microsoft.AAD.BrokerPlugin/APPLICATION_CLIENT_ID
msauth.com.anthropic.claudefordesktop://auth
```

`http://localhost` is the loopback redirect for browser sign-in. Microsoft Entra returns its response to a temporary listener on the member's own machine, so the response stays on the device.

The other two let Claude Desktop use brokered sign-in, meaning sign-in through the operating system's account broker, on Windows and macOS devices that meet the brokered sign-in requirements. Brokered sign-in carries the device-identity claim, which Conditional Access policies like **Require compliant device** evaluate. `APPLICATION_CLIENT_ID` stands for your app's Application (client) ID.